### Can I work out a Go field name from the JSON?

*I've seen enough Claude Managed Agents Go code to spot the pattern: capitalize the JSON key, maybe stick `Of` in front. For calls I have no Go example of, can't I just apply that?*

Look it up instead. For any Managed Agents class, method, namespace, field or behavior you haven't seen in Go, check the Go SDK repository (`github.com/anthropics/anthropic-sdk-go/v2`) or the relevant documentation page. Don't derive it from a cURL request body, and don't translate it from another language's SDK.

The real names show why guessing fails. A session's agent goes through `anthropic.BetaSessionNewParamsAgentUnion`, and limited networking is `anthropic.BetaLimitedNetworkParams` placed under `OfLimited`. Names can also differ by release: `OfBetaManagedAgentsAgent` is spelled `OfBetaManagedAgentsAgents` in Go SDK 2.16.0 and earlier.